sec-default, the security mod in Claude Code, remembers the model's calls and checks whether an effect of a person's mod matches one. Among its matches are three kinds. The first is a `$.tool.call` or `$.mcp.call` of the same tool on the same arguments. The second is a `$.tool.call` of a tool that runs a command or a script (Bash, PowerShell, Monitor, REPL, the desktop's workspace shell) whose input holds a remembered command or text whole. The third is a write to the file of a remembered Write, Edit or NotebookEdit.